**Exact beta string for listing agents via `ant`?**

*Need the value with the date. Thanks.*

`managed-agents-2026-04-01`. When you run `ant beta:agents list`, the `ant` command-line tool for the Claude API sends that value in the `Anthropic-Beta` request header:

```text
Anthropic-Beta: managed-agents-2026-04-01
```

Agents are a beta resource, and the CLI attaches the matching beta header for commands in the `beta:` namespace, so there is nothing for you to type. Pass `--beta <header>` only when you want to override that default. You can read the value off a live request with `ant --debug beta:agents list`, which prints the request headers to stderr.